How much branching logic has to be rewritten? That is the worry of a developer whose Java service for a chess-coaching site handles Claude Managed Agents (beta) values that can take several forms, with one code path for each form. She is about to adopt Java SDK v3, which uses API version `2026-10-21` and removes the single-member enums of required `type` fields.

The branching can stay. Such either-or values are unions, and in Java SDK v3 a union's `is*()` methods, `as*()` methods and visitor don't change. They remain the way to tell variants apart.

The edits fall on the construction side. When a class has no required field left after losing `type`, its unions drop the overload that took the enum, such as `ofAlwaysAllow(type)`, and the class loses `of(type)`. Build the object itself like this:

```java
BetaManagedAgentsAlwaysAllowPolicy.builder().build();
```